Wen manages the engineering team at a travel agency and keeps an inventory of everything the team's AI agents are connected to. A developer has asked to add payment lookups for the agency's Checkout.com account, and Wen needs to record how many tools come with that and how they are organized.

The Checkout.com plugin in the Claude marketplace lists 12 tools, and their names fall into two groups by prefix. Eight begin with `developer-documentation___`, for example `developer-documentation___docs_search`. The other four begin with `payment-actions___`, for example `payment-actions___get_payment_details`. Each prefix ends in three underscores before the tool's own name.

Wen's inventory entry can therefore read: 12 tools in total, eight developer documentation tools and four payment tools. The listing also notes that Production account access is read-only.